**When Claude loses track of what belongs together in a long prompt**

A prompt packed with content can leave Claude unsure about two things: which passages go with which, and what role each part of the text plays. This does not happen every time, but it can, and prompts built by inserting large amounts of data into a template are where added structure matters most. A simple remedy is to wrap each block of content in XML tags, that is, an opening and a closing marker in angle brackets, such as `<records>` and `</records>`. The tags add the structure that the raw text lacks.